Glossary terms pulled from a document cannot be predicted when a schema is designed, and Claude structured outputs let Claude return only object keys that the schema lists. A dictionary type would therefore yield `{}` through the Python and TypeScript SDKs, or an error from the Java and Ruby SDKs. The workable design moves each term into a string field and returns one item per term. That design is the key/value array:

```json
{
  "type": "array",
  "items": {
    "type": "object",
    "properties": {
      "key": { "type": "string" },
      "value": { "type": "string" }
    },
    "required": ["key", "value"],
    "additionalProperties": false
  }
}
```